Slide decks, spreadsheets, Word documents and PDFs come up often enough that a developer does not need to author a Skill (a package of instructions and resources for Claude) to handle them. Anthropic already supplies Skills for common tasks in PowerPoint, Excel, Word and PDF. Users can reach them through the Claude API, in claude.ai, or on some, though not necessarily all, cloud platforms. Anthropic calls this set the pre-built Agent Skills.